Vendor AI contract review is the main workflow for procurement or legal staff. AI policy governance, escalation and board-level issues belong to the GC (general counsel) or legal ops. Triage of use cases and review of launches with an AI component go to product counsel, while impact assessments, vendor AI review and regulatory gap analysis go to privacy counsel or AI governance counsel. Those four roles are the intended users of `ai-governance-legal`, the AI Governance Plugin in Anthropic's claude-for-legal repository.